Pages in a company wiki rarely nest deeper than a parent and its children, but the import tool's schema lets a page contain pages forever. The developer wants Claude to migrate hundreds of pages from a script while keeping the common levels spelled out.

With programmatic tool calling, Claude's code calls tools in a code execution container (`code_execution_20260120` or later). A `$ref` cycle in `input_schema` blocks it with `Circular $ref detected`. Unrolling the recursion to a fixed depth removes the cycle. Any deeper nesting is explained in the `description` of the innermost level:

```json
{
  "type": "object",
  "properties": {
    "title": {"type": "string"},
    "child": {
      "type": "object",
      "description": "May hold a further child with the same title/child shape.",
      "properties": {"title": {"type": "string"}}
    }
  }
}
```

This schema never refers to itself, so the tool can have `code_execution_20260120` in `allowed_callers`.